**The Control subject in Claude Tag federated agent access**

The **Control subject** is a reserved agent whose token the console's connection check sends to your gateway. It isn't one of your channels' agents. A gateway rule that accepts only specific agents and lists the **Control subject** passes the check, yet Claude Tag's requests from a channel whose agent is unlisted still get 403. A gateway that pins exact subjects should add the **Control subject** with no access.